# Self-check quiz: signing out members of a Claude Enterprise organization

All questions concern the beta Admin API endpoint `POST /v1/organizations/users/{user_id}/sign_out`, called with a `write:members` key and the header `anthropic-beta: admin-user-sign-out-2026-10-08`.

**1. A script sends the same sign-out twice by accident. What does the second call return?**
It returns 200, even if nothing remains to end. If the person gained a session, trusted device, or OAuth token in between, the second call ends it.

**2. A call returns 503. Is the member signed back in?**
No. A service that the request needs was temporarily unavailable, but whatever had already ended stays ended. Sending the request again ends the rest.

**3. Seconds after a 200, the member's phone shows a Claude notification. Did the call fail?**
Not necessarily. Push-notification registrations are removed asynchronously, typically within a minute and in rare cases later. A 200 confirms neither that removal nor the clearing of browsers where the person skipped two-step verification.

**4. Who can sign out your primary owner?**
Nobody else in the organization can. The API answers 400 `cannot_sign_out_primary_owner`, and the Members page can't do it either. The primary owner ends their own sessions from their account settings in claude.ai.

**5. A member of your organization is primary owner of a different one. Is the request refused?**
No, because only the role held in your organization counts.

**6. The signed-out member once created an Admin API key. Does it still authenticate?**
Yes. API keys survive the sign-out, and a `write:members` key also outlasts its creator's role change or departure. Delete an Enterprise Admin API key in the **Keys** section of `https://claude.ai/admin-settings/api-access`, or at `https://admin.claude.com/api-keys` when it isn't listed there.